**I'm new to this and I post for a little bakery on Instagram, Facebook and Pinterest, and I'd love to add TikTok. A friend told me the A1 Lane plugin handles the first three but not TikTok yet. Was she right?**

She was, with some conditions. The Claude marketplace listing for A1 Lane says that it "works today" with YouTube, X, Pinterest, Threads, Bluesky, Mastodon, Discord and Telegram. For Instagram, the listing names professional accounts, and for Facebook it names Pages that you manage. LinkedIn personal profiles are supported too, marked as limited. TikTok is described as "in review," so it isn't among the working platforms in that listing. Pinterest carries no condition, but check that the bakery has an Instagram professional account and a Facebook Page that you manage.